"All our systems run on the same time," a controls technician tells the investigator, who wonders whether that assurance is enough to build a timeline on. The `root-cause-capa` skill in Claude for Manufacturing, Anthropic's plugin for plant work, relies on a measurement instead. During setup, the plugin's `onboarding` skill runs an offset self-check: it cross-correlates a single event recorded in two systems and reports the measured difference as the observed clock skew.

Among the timing facts available in the `## Plant context` block, the skill's time-alignment reference calls this result the useful one. Its reason is that "A declared configuration is what somebody believes; the self-check result is what the clocks actually did." When Claude later verifies alignment for an investigation, the skill has it apply the known per-source offset that this self-check produced.